**Q: I read that Claude Desktop keeps its data in `%LOCALAPPDATA%\Claude-3p` now. So the update moved everyone's data there on our Windows machines?**

No, it moved nobody's existing data. Claude Desktop v7.37095.0 (2026-11-24) changed where third-party (3P) deployments keep the data of a new Claude profile: in `%LOCALAPPDATA%\Claude-3p`, outside the app package. Existing Claude profiles stayed where they were.

The change covered Windows 10 (21H2 and later) and Windows Server 2022, and it excluded the Microsoft Store version of the app. Your fleet can therefore hold a mix of locations. A profile created on Windows Server 2022 after the update uses `%LOCALAPPDATA%\Claude-3p`, while a profile from before the update keeps its earlier location.